**What's Mem with Claude meant for? Just meeting notes?**

Meeting notes are one of seven uses that Mem's listing in the Claude Marketplace suggests. For meetings, the listing names synthesizing notes and pulling action items from them. The other suggested uses are deep research, personal knowledge management (abbreviated PKM), knowledge repository building, task management, prioritization, and content development. Mem is described there as an AI notebook whose knowledge base you connect to Claude, so the suggestions cover both working with what is already in your notes and building up new material. These are Mem's own suggestions for how to use the integration.